**Error code `sandbox_egress_restricted`**

`sandbox_egress_restricted` is one of two specific error codes listed for the Claude API's Update Workspace Member endpoint, which assigns a new workspace role to a user. The endpoint returns it with HTTP status 403, as the value of `error.details.error_code` in the response body. The other listed code, `workspace_member_limit_exceeded`, uses status 400.